Simone, an IT administrator at a media company on Claude Enterprise, is preparing a report on how each plugin is set to install for the organization. So far she has collected the settings by asking around.

Get Plugin (`GET /v1/organizations/plugins/{plugin_id}`) in the Claude API's Plugins API returns the relevant values with the Plugin object. The example response contains:

```json
{
  "organization_installation_preference": "auto_install",
  "organization_installation_preference_inherited": true,
  "reach": "contained"
}
```

The field `organization_installation_preference` holds the organization's installation preference, `auto_install` in this case. Next to it is the boolean `organization_installation_preference_inherited`, shown as `true`, and the `reach` field, shown as `contained`. These are example values, and her own plugins may report others. Simone calls the endpoint once per plugin ID with an Admin API key that has the `read:plugins` scope and records the three fields in her report.